An internal-tools developer is building an audit view that pairs every tool request from his agent with its outcome. The agent runs on Claude Managed Agents and uses several kinds of tools, and he has started writing a separate branch for each event name.

OpenTelemetry spans reduce those events to two part types. Each Managed Agents tool use or tool result event becomes one message part in the GenAI conventions format. On the request side, `agent.tool_use` and `agent.custom_tool_use` become `tool_call`, and `agent.mcp_tool_use` becomes `tool_call` with `anthropic_mcp_server_name`. On the result side, `user.tool_result`, `user.custom_tool_result`, `agent.tool_result` and `agent.mcp_tool_result` all become `tool_call_response`. When reading span messages, his view needs to handle only `tool_call` and `tool_call_response`, and the MCP server name field marks the calls that went to an MCP server.